Suppose a conversation on the Claude API is already running and a developer needs to bring in a new tool, alter the schema of an existing one, or switch a server tool to a newer version. Each of these can be done without invalidating the prompt cache. The way to do it is a beta feature from Anthropic, announced September 22, 2026, in which the tool's full definition is placed in a mid-conversation system message, meaning a system message sent partway through the exchange.